**canva-brand-kit-review: what does it map?**

It maps four things: approved logos, color roles, typography and reusable assets. The canva-brand-kit-review skill belongs to the Canva Design Skills - Automations.app plugin, which Automations.app offers in the Claude marketplace. The listing describes it as "Review a Canva Brand Kit and map approved logos, color roles, typography and reusable assets." In other words, the skill takes a Canva Brand Kit as its subject, reviews it, and lays out those four categories. Brand kits are one of the areas covered by the plugin's twelve independent Canva design workflows, alongside briefs, social assets, ads, presentations, templates, accessibility and export.